A connection to mcp.vazen.com and a skill for presenting retail figures come packaged together in a single Claude marketplace plugin. The connection is handled by the Vazen connector, and the presentation side is the job of the present-retail-data skill. Those two items are the listed contents of Ask Vazen, the plugin for analysing shelf, sales and shopper data from Vazen conversationally.